**Empty `data` or a 404 instead of a list version**

You expect a version of the eligibility list but get a 404 error or an empty `data` list. For a platform offering Enterprise Frontier Safeguards (EFS), unless its customers apply to Anthropic directly, the checks cover the credential and the organization. A credential from the platform's internal organization is the wrong one. Approval to offer EFS isn't enough alone, and neither is acceptance of the EFS terms, because the organization needs the two together. A persisting error or an empty list goes to the Anthropic account team.